Where should a Zoom Phone integration keep its OAuth token? According to the phone skill of the Zoom plugin, a partner-built Claude plugin in the anthropics/knowledge-work-plugins repository on GitHub, the token stays on the server and nowhere else. In that design the CRM web app, which handles event bridging and UI state for the Smart Embed iframe, reaches further down the stack by connecting to a server-side component called the backend API layer.